A catalog editor at a ceramics studio uploads a glaze chart from a desktop app, then asks Claude about it from a browser. The studio's developer stores one app label for the whole conversation and can't decide which is right.

Both are. Inference hooks, available only to Claude Enterprise organizations, send frames to an AI security server for verdicts, and `source.client` depends on the frame. In prompt frames (sent before inference starts) and tool call frames (sent before tool calls run, with **Validate tool calls** on), it normally describes the app that sent the user's latest message. In a file frame, sent with **Check files** on, it describes the app that uploaded the file.

Record it per frame:

```python
row = (frame["request_id"], frame["type"], frame["source"].get("client"))
```

Using `.get` matters because scripts and scheduled runs can have `source.client` `null` or absent.